**Q: My coding agent has Claude's advisor tool but barely ever calls it. How do I fix that?**

Steer it through the system prompt. Under-calling is a known tendency with the beta advisor tool (`advisor_20260301`) in some domains, coding especially, when the executor (the faster model doing the work) gets no instructions about it. Anthropic suggests two blocks that aim for consistent timing and roughly two to three calls per coding task: one on when to call, one on how to treat the advice. Prepend them to the executor's system prompt, timing first and advice handling immediately after, ahead of any other sentence mentioning the advisor. An excerpt from each, in order:

```text
Call advisor BEFORE substantive work — before writing, before committing to an interpretation, before building on an assumption.
```

```text
Give the advice serious weight.
```